**`AIOHTTP_EXC_MAP` in the vendored `transport.py`**

`AIOHTTP_EXC_MAP` is the mapping from aiohttp exceptions to httpx exceptions in `transport.py`, one of the httpx-aiohttp files vendored in the Anthropic SDK for Python. Anthropic PBC changed two of its entries, those for `aiohttp.ClientConnectionError` and `aiohttp.ConnectionTimeoutError`. The stated aim is that a connection that fails without timing out is not reported as a timeout.